An address such as `https://yourcompany.my.salesforce.com/services/oauth2/token` is a Salesforce org's token endpoint, and when connecting Salesforce to Claude Tag it belongs in the **Token URL** field. The two values copied from the Salesforce connected app (or External Client App) have differently named destinations in the same form: the Consumer Secret is entered as **Client secret**, and the Consumer Key is entered as **Client ID**.